# Sequence of Checks Before `pia-generation` Delivers a PIA

The `pia-generation` skill in the privacy-legal plugin of the GitHub repository anthropics/claude-for-legal sets several checkpoints between a request and a finished Privacy Impact Assessment (PIA).

**At the outset: matter context.** The skill reads `## Matter workspaces` in the practice-level CLAUDE.md. In-house users have it disabled by default, and practice-level context applies. When it is enabled but no matter is active, the skill asks: "Which matter is this for? Run `/privacy-legal:matter-workspace switch <slug>` or say `practice-level`."

**Before writing: prior work.** The outputs folder is scanned for earlier results on the same activity. If neither a triage nor a PIA is there, Claude is told to state that plainly and call the run a cold start, so the reviewing attorney knows the check happened and found nothing to reconcile.

**At intake: the product team.** The skill regards a PIA as a recorded conversation with the product team about what data, why, how long, who sees it and what could go wrong.

**Before producing output: the destination.** If the user has named where the PIA is going, the skill asks whether that place is inside the privilege circle. By its account, protection is waived by sharing with public channels, company-wide lists, counterparty or opposing counsel, vendors, and, for work product, clients.

**If the destination looks outside the circle: a choice.** Claude is to raise a flag and offer a privileged version limited to legal, a sanitized version for the wider channel, or both. Quietly adding a privileged header and helping paste the output where that header gives no protection is what the skill says not to do.